No public URL has to be set up for an agent in Claude Managed Agents to trigger code on your host. Requests come down a connection that your process already holds open, and answers go back in a call that your process makes, both under one Anthropic API key. That makes the process, called the orchestrator, a client with no unauthenticated listener. The incoming request is `agent.custom_tool_use` on the SSE stream, and the outgoing answer is `user.custom_tool_result`, delivered with `events.send()`.